A volunteer wants to make an astronomy club's stargazing chatbot cheaper to run. She can read its source, which calls the Claude API with a long telescope manual inlined into every request, but she has never seen a bill, the app logs no `usage` data, and she has no access to usage or cost reports.

A pure code read supports ordering, not amounts. Each lever's savings ceiling is quoted as a relative bucket ("largest / medium / small") or as an order-of-magnitude band, with no specific figures. Her shortlist could say: caching the stable prefix, largest; trimming tool schemas, medium; shortening replies, small.

Writing "saves $40 a month" would dress a guess as a measurement. To move up a tier, she can add per-request `response.usage` logging, itself a free win, or ask for the bill total; either one allows ceilings expressed as a percentage of the bill.